Formal review is the process in which a SEP, a proposal for the Model Context Protocol (MCP), is examined at a regular Core Maintainer meeting and put to an acceptance vote. It takes three weeks. The count starts when release managers publish the meeting agenda, 2 weeks before the meeting, and it ends when the acceptance vote closes. That vote opens after the proposal is presented and remains open for 7 calendar days.